Coinversa Pulse, a Claude marketplace plugin for Hyperliquid data, includes these tools whose names begin with `builder_`: `builder_cohorts`, `builder_fills`, `builder_journey`, `builder_leaderboard`, `builder_lifecycle`, `builder_orders`, `builder_overlap`, `builder_profile`, `builder_retention` and `builder_traders`. It also has two asset tools, `list_asset` and `list_assets`. These twelve belong to a set of over 100 tools that the listing describes as all read-only.